**Adding a route without breaking existing code**

A new route in a Python file should leave the code that already works intact. When Claude, acting as an agent, receives a request to add an `/items` route, its first step is to read `main.py` and learn how the existing code is structured. The edit that defines `get_items` comes second, once Claude knows what it is changing. That sequence illustrates the pattern called reading before writing.